**Q: Is the legal-clinic cold-start interview something I only ever touch right after installing?**

No. The cold-start-interview skill in Anthropic's claude-for-legal legal-clinic plugin is described as a one-time setup, but it names four occasions for use. The first is a fresh install. The second is when the clinic's CLAUDE.md, the file holding the clinic context, still has placeholders. The third is redoing setup, which you request with the `--redo` argument. The fourth is re-checking integrations, which you request with `--check-integrations`. The base command in every case is `/legal-clinic:cold-start-interview`.